Over a semester, a graduate student named Farid sent Claude conversation links to labmates, a tutor and his advisor. He can't remember which conversations he passed along, and he has started searching old emails and text threads to rebuild the list by hand.

Claude already keeps a log of shared chats, so the search is unnecessary. To reach it, Farid navigates to Settings > Privacy, finds the Your data section, and clicks "Manage" next to Shared chats.

That click opens the Shared chats modal, a window that gathers his previously shared content in one place. Each entry gives the chat's title, the date shared and the link. The same window has an "Unshare" option next to each listed chat, in case he finds one that he no longer wants available.